**Q: Our Google Cloud org forces soft delete and a retention policy on every bucket. Surely that's harmless for Claude's EFS storage?**

Both can conflict with the setup. For Enterprise Frontier Safeguards (EFS, in beta) customer-owned storage on Google Cloud, `constraints/storage.softDeletePolicySeconds` has to allow a value of 0, and `constraints/storage.retentionPolicySeconds` must not apply to the bucket's project at all.

Review three more constraints at the same time:

- `constraints/cloudkms.allowedProtectionLevels` needs to allow `HSM`, the protection level of the Cloud KMS key that the Terraform file creates.
- `constraints/gcp.resourceLocations` needs to allow the region you pick for the bucket.
- `constraints/gcp.restrictCmekCryptoKeyProjects` needs to allow this project.

Make these changes before you apply the Terraform file, and give a policy change up to 15 minutes to take effect.